After switching its show-notes generator to `claude-opus-5-6`, a podcast host's web app gets a 400 error on each request. The code writes the first words of Claude's reply itself, and the developer tries an older API version to bring the behavior back. The error stays.

Those opening words are a prefill, meaning an `assistant` message placed last in `messages`. In the Claude Messages API, the model decides whether a prefill is accepted, and the API version plays no part. Claude 4.5 and earlier models accept one unless the model is retired on the platform in use, in which case all requests to it fail. Every other model, `claude-opus-5-6` included, returns a 400 error.

The fix is a prefill alternative. End `messages` with a `user` message, then describe the show-notes format in the `system` field, or use structured outputs if the app needs JSON that follows a schema.